The `settings` object of a channel in the Claude Tag API (beta, Claude Enterprise only) contains only what that Slack channel stores, not what it inherits. In the excerpt below, `enabled` is `null`, so the channel inherits whether Claude is on. Finding out if Claude Tag, Claude's Slack teammate feature, is on there requires reading what applies in the channel.

```json
"settings": {
  "enabled": null,
  "instructions": "Answer in the language of the question.",
  "model": null,
  "environment_id": null,
  "guest_policy": null,
  "reply_mode": null
}
```